**`option.WithFederationTokenProvider()` and its counterparts**

`option.WithFederationTokenProvider()` is the Go Anthropic SDK option that receives an AWS STS identity token for Claude API Workload Identity Federation. The other non-Python SDKs spell the option differently:

- Java: `IdentityTokenConfig`
- Rust: `.identity_token()`
- PHP: `identityProvider`
- C#: `IdentityTokenProvider`
- TypeScript: `identityTokenProvider`

Where the option takes a token provider, the SDK calls STS again on each refresh.